**Something to read, something to change, or a destination**

A location named in one of Claude's file requests can play three roles. It may be the thing to look at, either a file or a directory, when the command is `view`. It may be the file to modify, when the command is `str_replace` or `insert`. With `create`, it is the place where a new file should be written, such as `test_primes.py`. The text editor tool of the Claude Messages API (`str_replace_based_edit_tool`) sends the location under the same key in all three cases: `path`, inside the call's `input`.